A minor style or preference issue in marketing copy is rated Low. Something inconsistent with guidelines but not damaging is rated Medium. Content that contradicts brand voice, contains compliance risk, or significantly undermines messaging gets the top rating, High. This three-level severity scale fills the Severity column of the Detailed Findings table in brand-review, a skill in the marketing plugin from Anthropic's knowledge-work-plugins repository.